**Can I control when people get timed out of Claude Enterprise or have to sign in again?**

Yes, through the session security settings. In Claude Enterprise, these settings let administrators configure session timeout, re-authentication and session management policies. They are one of several identity and access management controls, and they handle a different job from the others. SSO (single sign-on, through SAML 2.0 or OIDC) covers how users sign in, IP allowlisting restricts Claude to approved IP ranges, and Tenant Restrictions block unauthorized Claude organizations from your network. For timeouts and repeat sign-ins, session security settings are the place to look.